**Group headers in the tres-recon-gaps dashboard**

The tres-recon-gaps dashboard in the TRES Finance plugin for Claude Code groups reconciliation gaps by asset. Each group header shows a 36×36px purple-tinted avatar bearing 2-letter initials taken from the asset symbol, followed by the name, the platforms list, the row count and the net fiat gap. That net figure is colored blue or red according to its sign. Groups start open by default, and a click anywhere on the header toggles the group.